A five-person startup making a recipe app has nobody with spare time to build pipelines. Its founder, Hana, wants Claude reading the team's pull requests (PRs) as soon as possible and would rather flip a switch than maintain new CI jobs.

The managed Code Review service fits, because it is the fastest way to start Claude PR reviews. An Owner of the Claude organization enables the service and selects the repositories it should cover. If Hana holds the Owner role she can do this herself; otherwise she asks the person who does.

The alternative, the claude-code-action running in the team's own CI, is meant for teams that need control of the pipeline or want API calls routed through their own cloud agreement. Hana needs neither. She still has to set up branch protection that requires a code owner's approval.